An administrator can let a plugin version through in spite of the verdict from its security scan, and that allowance can be revoked. The Claude API's `GET /v1/compliance/activities` reports either change under one type, `claude_plugin_security_scan_override_updated`. The scan reaching its verdict is a separate event with its own name, `claude_plugin_security_scan_completed`, so tracing a verdict and its override means filtering on both.